**Who gained or lost access to a Claude Code Security scan project**

Adding a person to a Claude Code Security scan project, changing their role, or revoking their access each shows up in the Compliance API feed (`GET /v1/compliance/activities`). The matching `action` values are `"member_added"`, `"member_role_changed"` and `"member_removed"`, with `"unspecified"` as a fourth possibility; a member promoted to project owner also appears as `"member_removed"` without losing access. The affected person is in `member_id` and the project is in `scan_project_id`. The type of these entries is `claude_code_security_scan_project_member_updated`.